**Q: I keep seeing a skill called mcp-builder mentioned. What is it, and when would I use it?**

mcp-builder is a skill in Anthropic's anthropics/skills GitHub repository, defined in the file skills/mcp-builder/SKILL.md. A skill is a folder of instructions, scripts and resources that Claude loads dynamically for specialized tasks. This one is a guide for creating high-quality MCP (Model Context Protocol) servers, which enable LLMs to interact with external services through well-designed tools.

Its description says to use it when building MCP servers that integrate external APIs or services. It covers two language stacks: Python with FastMCP, and Node/TypeScript with the MCP SDK.